After two weekends building a new notebook, a data analyst opens a pull request to the anthropics/claude-cookbooks repository on GitHub and types "adds my notebook" in the first box. He wonders whether that is enough.

It falls short of what the repository's pull request template requests. The Description section, which comes first in `.github/pull_request_template.md`, carries two prompts written as comments:

```markdown
## Description

<!-- Provide a clear and detailed description of your changes. -->
<!-- For cookbook contributions, explain what the cookbook demonstrates and why it's valuable. -->
```

The first prompt covers every contribution. The second applies to him because he is contributing a cookbook, so he needs to state two more things: what the notebook demonstrates and why it is valuable. Detail matters here because the same template warns that pull requests lacking sufficient detail may be closed.